**Which client option changes the socket keep-alive setting in Python?**

A developer may want socket behavior that differs from what the Anthropic Python SDK applies out of the box. Out of the box, the SDK softens the effect of idle connection timeouts on some networks by enabling a keep-alive option on the TCP socket. That choice is not fixed. It can be overridden when the client is given a custom HTTP client, and the option that accepts one is named `http_client`.